**How to set an organization default model for Claude Code**

This procedure is for organization admins on a Claude Enterprise plan. Members need Claude Code v2.1.196 or later and sessions authenticated with the Anthropic API.

1. **Choose the scope.** In the claude.ai admin console, set a default model for the whole organization, for individual custom roles, or both. Once it is set, the Default option in Claude Code resolves to that model.

2. **Check for overlapping roles.** A default on a custom role covers that role's members and wins over the organization-wide default. If a member belongs to several roles with different defaults, the most capable of those models applies.

3. **Have members relaunch.** Claude Code reads the organization default a single time, at startup. Anyone with a session open keeps working as before and picks up your change on the next launch.

4. **Warn members about saved models.** If the organization default is not configured to override user selection, the first interactive launch after the default changes can remove the `model` key from a member's user settings. This happens once, so that the new default applies.

5. **Verify in the picker.** Run `/model` and look at the Default row. It should show the chosen model's name with the label Org default. The label is the same for an organization-wide default and a role default, so it doesn't tell you which scope supplied the model.

6. **Check the usual family's row.** If your default belongs to a different model family than the account type's usual default, the picker in v2.1.199 and later keeps a separate row for that usual family, and members can switch to it for a session. Members on v2.1.196 through v2.1.198 won't see that row.